**Q: I'm new to this plugin. If my alts platform is connected but the `/pre-meeting` check comes back empty or incomplete, what will I read in the document?**

That depends on the result. In Claude for Financial Advisors, if the held-away alts read returns `NOTHING FOUND` or a count of none, the line says nothing was found in that platform for the household. It also states what the read searched or, for a count of none, what Claude asked the platform for. That tells you the platform was checked and nothing was guessed. If the platform is connected but the read comes back `PARTIAL`, the line reads:

```
— alts coverage not checked; run /alts-brief if this household holds alternative investments
```